Eight or more tool-calling steps per agent run, up from an earlier 4–5, is one of the headline results in an Anthropic customer case study. The increase in how far agents went autonomously came with Claude and required no engineering changes; the specific model versions are not given. The customer that reported it is Dust, a European startup running a multiplayer AI platform for human-agent collaboration.